`context_management` is an optional parameter in the `params` of a request sent to the Claude API's beta `POST /v1/messages/batches` endpoint, typed `BetaContextManagementConfig` or null. It controls how Claude manages context across multiple requests, for example whether function results are cleared. A request cannot combine it with `compaction`, the parameter that has the conversation in `messages` summarized when set on `POST /v1/messages`.